A solo maintainer of an open-source library has two jobs this week: renaming variables across a few files, and chasing an intermittent bug whose cause nobody understands. She has been using the biggest model for everything and asks whether that is sensible.

Lydia Hallie's August 14, 2026 article on Claude Code sessions advises matching the model to the job: "use a larger model when the problem is genuinely hard or ambiguous, and a smaller one when the work is routine." The renaming suits a smaller model, and the mysterious bug suits a larger one.

The reason is that a bigger model does more work on both input and output tokens, and every other token cost gets multiplied by the model's price. She picks with `/model`, ideally at the start of each session, because switching mid-conversation can break the prompt cache.